Order matters for an agent that both runs tools and summarizes its history. Say Claude's latest turn ends by calling a weather tool, and the application wants a summary at that moment. It should run the tool and send the results for that turn, and only then ask for the summary. Skipping ahead gets the request rejected, since a pending tool call in the final `assistant` turn violates a requirement of on-demand compaction, the Claude API beta enabled by `compact-2026-09-04`.